The Claude Enterprise Analytics API's old session-counting rule depended on where a chat had moved. A chat counted as a session after it moved into a Cowork cloud sandbox, the environment where Claude runs code, and that included later days. A change that Anthropic announced on Nov 20, 2026 began replacing this rule, though each chat keeps the old rule until it switches to the new one.